**Do students need to type their answers to use Pratham's Anytime Testing Machine?**

No. In the Anytime Testing Machine (ATM), the practice assessment system that the education nonprofit Pratham built with Claude, students write their answers by hand on paper and then photograph them. The system converts those photographs to text. Claude then evaluates each response on three things: content, accuracy and expression. According to the Claude case study on Pratham, the ATM was designed for the conditions in which Pratham actually works, and the paper-and-photo workflow is how student answers enter the system.